The `starting_at` query parameter is the only required parameter of the Claude Code Analytics API endpoint, `/v1/organizations/usage_report/claude_code`, which belongs to Anthropic's Admin API. It takes a string containing a UTC date in YYYY-MM-DD format. Despite its name, `starting_at` does not open a date range: the response holds metrics for that one day only.

```bash
curl "https://api.anthropic.com/v1/organizations/usage_report/claude_code?\
starting_at=2025-09-08" \
  -H "anthropic-version: 2026-10-21" \
  -H "x-api-key: $ANTHROPIC_ADMIN_KEY"
```